**Q: Does the service account behind an Anthropic federation rule have to belong to the workspace the token is for?**

That depends on how the rule is enabled. In the Anthropic Terraform provider (public beta), an `anthropic_federation_rule` mints access tokens that act as a target service account, each scoped to one workspace. When the rule is enabled via `workspace_ids` or `applies_to_all_workspaces`, the target service account must be a member of the workspace the token is scoped to. It is implicitly a member of the default workspace.

The exception is a rule that carries only the legacy `workspace_id` binding. Such rules do not enforce the membership check.